**A value with no unit in an ASM conversion**

An instrument value may arrive without any stated unit, and someone who knows the field may be able to guess one. In Allotrope Simple Model (ASM) conversion that guess is ruled out: the value gets the string `(unitless)` as its unit, and a unit is carried over only when the instrument data states it explicitly. A calculated result with no unit looks like this:

```json
"calculated-result": {"value": 5.8, "unit": "(unitless)"}
```

This is the unit handling rule in the field classification guide of the Bio-Research plugin's instrument-data-to-allotrope skill.